**Q: Which answers are shared across claude-for-legal plugins, and which are per plugin?**

According to the legal-clinic cold-start-interview skill in Anthropic's claude-for-legal repository, the shared company profile holds practice setting, company name, industry, what the company sells, size, jurisdictions, regulators, risk appetite and escalation names. Those questions should not be asked again if the profile already exists at `~/.claude/plugins/config/claude-for-legal/company-profile.md`. Plugin-specific questions stay per-plugin. The skill's examples of these are playbook positions, review framework, house style and supervision model, so a clinic's supervision model is asked about in the legal-clinic setup even when the shared profile is present.